Hours instead of days of iteration is the time Anthropic reports for drafting blog posts, social media campaigns and product announcements with AI help. Keeping that output consistent with the brand is handled by custom instructions, written by the Marketing team, that capture the company's voice and style guidelines. The assistant that follows those instructions and helps with the drafts is Claude.